# Forum answer: "My client deletes blocks after a Claude API fallback. Is that a bug?"

**Question.** Our Claude API client strips several blocks from any assistant turn containing a `fallback` block before resending it. It also trims text blocks. We replay thinking, and I read that preserved thinking fails blocks when earlier history changes. Should I remove this code?

**Answer.** Keep it, after confirming three details. The Refusals and fallback page, under "Continuing the conversation", asks clients to leave out the `thinking`, `redacted_thinking`, client-side `tool_use` and unpaired `server_tool_use` blocks that come before the final `fallback` block, and it has the full list. The prefix check, which verifies that the conversation ahead of a replayed thinking block is unchanged, does not treat this omission as a break. Confirm that:

1. the cut is measured from the *final* `fallback` block in the turn;
2. the blocks are left out from the first time the turn is sent back;
3. the `fallback` block remains where it appeared.

The trimming is harmless as well. Leading and trailing whitespace of a text block is disregarded, and a text block with nothing but whitespace is ignored.

If the same code also drops thinking from ordinary turns, two other rules come into play. Consecutive thinking blocks, with no other block separating them in the turn, are checked as a group: omit the whole group or none of it. Do not rely on the `prefix_diff.py` script to catch a partial omission, since it does not test for one. Also, when an assistant turn's `tool_use` has no `tool_result` yet, that turn should be sent with its thinking in place.